What Claude learns about a small business during onboarding is saved as named fields. Business, Size (headcount with the owner included) and three Top headaches describe the company. Connected tools lists its active connectors, while Country, Currency and Financial year end give its locale. Website, Brand colors and Logo capture the look, and Output preference, Notion destination and Canva brand kit govern output. Weekly cadence holds a trigger phrase and day, and Onboarded holds a YYYY-MM-DD date. Together they form the `## Business context` template of `smb-onboard` in Anthropic's Small Business plugin.